**Q: What does the "Create your agent" button on the Research Desk Setup tab make?**

In Act 1 ("Say hello", 15 minutes) of Anthropic's Research Desk workshop for Claude Managed Agents, clicking it creates two things, once you have confirmed that the credential and EDGAR identity show as present.

The first is an Environment: a managed cloud container template with `edgartools` preinstalled and networking limited to SEC and package hosts. The second is the head of research, an Agent that at this stage is nothing but a system prompt, stored in `prompts/head_hello_system.md`.

You can open that agent in the Claude Console. The same agent id is the one you keep upgrading for the rest of the workshop.